Lena joined a web team as its designer and noticed that the automated Friday summary has no place for design decisions. The colleague who arranged the summary has moved to other work, so Lena assumes she must track him down or start over.

She can make the change herself. The summary is produced by a Claude Tag routine, standing work that Claude runs on a schedule in the channel. Anyone in the channel can change what a routine covers by describing the change in a message. Lena might write, "@Claude, add a section on design decisions to the Friday digest." Claude applies the change from the next run of the routine, so Lena should look for the new section in the coming Friday's post.